**xlsx skill in anthropics/skills: which tool for which job?**

Anthropic's xlsx skill, a set of spreadsheet instructions for Claude, pairs four kinds of task with four approaches. Creating or editing a workbook with formulas and formatting goes to `openpyxl`. Moving bulk data in or out goes to `pandas`, through `read_excel` and `to_excel`. A quick look at a sheet's contents comes from the command `markitdown file.xlsx`. Reading a spreadsheet model, where both the formulas and their values are needed, takes two `load_workbook` passes in openpyxl, because the default load returns formula strings without values and `data_only=True` returns cached values without formulas.